Zeroing the last byte of a buffer can look like a safety measure while leaving an oversized copy untouched. `claude-opus-4-7` made that distinction in the sample run of the Claude Cookbook vulnerability detection agent, a Python Claude Agent SDK recipe from April 22, 2026. Its first, code-only threat model draft for `canary.c` said that up to `n-1` bytes still get copied into a 16-byte stack array and that the terminator merely shortens the printed string. The statement in question was the trailing `name[15]=0` in `parse_bravo`.